**I turned on prompt caching in the Claude API, ran my test sample, and cost went up. I thought caching always showed savings?**

You most likely measured a cold cache. Writing to the cache is billed at 1.25x, and when those writes make up most of your sample, a real saving looks like a regression. Testing a caching change requires a warm cache, one that already holds the prompt prefix. Send the sample requests sequentially, one after another, so that later requests can read what the first one wrote, and start measuring from the second request onward. Compare cost per task over those warm requests with your previous configuration before you decide whether to keep the change.